A museum's audio-guide chatbot has run on Claude Haiku 4.5 and is about to trial Claude Sonnet 5.6, with a rollback switch in case visitors prefer the old one. Its developer asks whether in-progress chats keep their reasoning in both directions.

Only the forward move does. Thinking blocks are the reasoning from earlier turns that an app sends back, and preserved thinking sets which of them a model can use. Every Claude model reads blocks from Claude Opus 4.8, Claude Sonnet 5, Claude Haiku 4.5, and earlier Claude Opus, Sonnet, and Haiku models, so Claude Sonnet 5.6 reads the Haiku 4.5 blocks.

Those earlier models read blocks only from each other. After a rollback, Claude Haiku 4.5 can't use what Claude Sonnet 5.6 produced. That needs no cleanup code: keep sending the whole conversation, and the API drops the unreadable blocks without an error and without billing them.